**`retries_exhausted` after a limit error in Managed Agents on Amazon Bedrock**

`stop_reason: retries_exhausted` is what a thread goes idle with after a `BetaManagedAgentsToolUseLimitReachedErrorObject` or a `BetaManagedAgentsCompactionLimitReachedErrorObject` in a beta Managed Agents session on Amazon Bedrock. A child thread then terminates. The next `user.message` starts a new turn. There are two variations: with `async_tools` enabled on the session, the thread can stay `running` first, and if a tool call is still waiting on the client, the thread can go idle with `requires_action` and not terminate.